**Can't I just paste all ten thousand people from my corpus into one prompt and have Claude dedupe them?**

No. Feeding ten thousand PERSON entities to Claude in a single prompt doesn't work for entity resolution, the step that collapses different names for the same entity into one canonical node.

Use blocking first. Blocking means grouping candidates by cheap signals before Claude sees them, such as the same last name, overlapping tokens, or embedding similarity. Claude then only arbitrates within each small block, deciding which names refer to the same person. The resolution prompt from the Claude Cookbook knowledge graph guide works unchanged on blocks of 50–100, so the added work is the grouping step in front of it.